A controller has inherited a finished forecast from a colleague who left. She wants an orderly list of areas to examine so that nothing is skipped.

The 3-statement-model skill offers one. It belongs to the model-builder plugin in Anthropic's financial-services repository, and it consolidates its audit procedures for completed templates into numbered categories:

- 1: currency consistency
- 2: balance sheet integrity
- 3: cash flow integrity
- 4: retained earnings
- 5: working capital
- 6: debt schedule
- 6b: equity financing
- 6c: net operating loss (NOL) schedule
- 7: scenario hierarchy
- 8: formula integrity
- 9: credit metric thresholds

Each category has its own status, and the statuses feed one master check, so a failure can be traced to the category where it occurred.